After finishing a morning on one client, a solo practitioner named Tomás needs to pick up a renewal for a different client without carrying the first client's context along. In the privacy-legal plugin of Anthropic's claude-for-legal repository, he changes the active matter with:

```
/privacy-legal:matter-workspace switch zenith-renewal
```

The `switch <slug>` subcommand works in three steps. It first confirms that `matters/<slug>/matter.md` exists; if it does not, it offers `/privacy-legal:matter-workspace new <slug>` instead. It then edits the `Active matter:` line in the practice-level CLAUDE.md to read `Active matter: <slug>`. That line is the single source of truth for which matter is active, and no separate state file exists. Finally, it shows the summary from matter.md so that Tomás can confirm he is on the right matter.